Batch processing is a Claude Platform feature for handling large volumes of requests. The requests are processed asynchronously and at reduced cost. Anthropic's Claude Platform page puts a number on that reduction, advertising "Save 50% with batch processing." The feature is listed together with prompt caching, effort and the advisor strategy (beta).